To write amounts, dates and periods correctly, skills in Anthropic's Small Business plugin need three values: where the business is, what it invoices in, and when its financial year closes. The first is stored as an ISO 3166 two-letter country code such as GB or AU, the second as an ISO 4217 currency code such as GBP or AUD, and the third as a day and month such as 30 June. All three sit in the `## Business context` block, follow the format in `skills/smb-onboard/reference/onboard-checklist.md`, and are captured by `smb-onboard`.